# Code review: a Python coding assistant that loses its cached system prompt

**Context.** A coding assistant on `claude-opus-5-6` uses the Anthropic Python SDK with threshold compaction, the Messages API beta (`compact-2026-01-12`) that automatically replaces older context with a summary when input tokens reach a threshold. The assistant has a long system prompt and relies on prompt caching, but the system prompt carries no breakpoint of its own.

**Finding 1: the system prompt is re-cached at every compaction.** Each new summary must be written to the cache. With no additional breakpoints in the request, the cached system prompt is invalidated too and gets written again alongside the summary.

**Requested change.** Send `system` as a list of text blocks and mark the last one with `cache_control`:

```python
client = anthropic.Anthropic()
messages = [{"role": "user", "content": "Help me build a website"}]
response = client.beta.messages.create(
    betas=["compact-2026-01-12"],
    model="claude-opus-5-6",
    max_tokens=16000,
    system=[
        {
            "type": "text",
            "text": "You are a helpful coding assistant...",
            "cache_control": {"type": "ephemeral"},
        }
    ],
    messages=messages,
    context_management={"edits": [{"type": "compact_20260112"}]},
)
```

With this shape the system prompt has a cache entry separate from the conversation. When compaction fires, that entry remains valid and is read, the summary is the only new write, and the same holds for later compactions.

**Finding 2: the summary could be cached as well.** When the assistant passes the `compaction` block back inside an assistant message, it can add a breakpoint to the block itself, so the summarized content is cached:

```json
{"type": "compaction", "content": "[summary text]", "cache_control": {"type": "ephemeral"}}
```

**Verdict.** Approve once the system prompt breakpoint is in place. The breakpoint on the `compaction` block is optional.